**Q: I'm writing a typed wrapper around the Bedrock memory store create call. What comes back in the response?**

In the Claude API beta on Amazon Bedrock, `POST /anthropic/v1/memory_stores` returns a `BetaManagedAgentsBedrockMemoryStore` object, which represents the Managed Agents memory store (a named container for agent memories) that you just created. It has eleven fields:

- `type`, always `"memory_store"`
- `id`, the unique `memstore_...` identifier
- `name` and `description`, both strings
- `metadata`, a map of strings
- `backend`, where the memories are kept
- `created_at` and `updated_at`, date-time strings
- `archived_at`, a date-time string or null
- `created_by`, the creating caller or null
- `resource_arn`, a string or null

Your types should treat `archived_at`, `created_by` and `resource_arn` as nullable.